Anyone checking which Claude add-ins for Microsoft apps had reached general availability will find that Anthropic's announcement drew a line between three apps and one. The spreadsheet, presentation and document add-ins were declared generally available, under the names Claude for Excel, Claude for PowerPoint and Claude for Word. The email add-in launched at an earlier stage, as a public beta open to all paid plans, and it is called Claude for Outlook.